Setting a limit on web access can itself switch web access on. On a self-hosted Claude Managed Agents server, an operator who adds a domain list or a page-token cap and applies the change gets a rule for all agents, but also enables `web_search` and `web_fetch`, which lets session text flow to the search service and to fetched sites. Three settings have this double effect: `web_tools.allowed_domains`, `web_tools.blocked_domains` and `web_tools.max_content_tokens`.